Copywriter Ingrid feels that a competitor's website is more convincing than her client's, yet she can't say which part is doing the work.

The competitive-brief skill in Anthropic's product-management plugin uses message architecture analysis to examine how a competitor communicates value. It asks one question at each of four levels:

- **Level 1, Category**: What category do they claim? Examples are CRM, project management and collaboration platform.
- **Level 2, Differentiator**: What makes them different within that category, such as AI-powered, all-in-one or developer-first?
- **Level 3, Value Proposition**: What outcome do they promise, such as "Close deals faster" or "never miss a deadline"?
- **Level 4, Proof Points**: What evidence do they provide? Customer logos, metrics, awards and case studies count.

Ingrid sorts the competitor's copy into these four levels, does the same for her client's site, and finds that her client's fourth level is empty.